AWS Marketplace purchases of the Claude Enterprise plan are billed the way sales-assisted Enterprise plans are, with one difference: the organization pays through AWS. Billing is monthly in arrears, meaning after the usage has happened, and is based on the organization's consumption. The organization doesn't purchase credits upfront as it would on a standard self-serve Enterprise plan.